The `claude_project_id` response field of the beta project tag endpoints on Claude Platform holds a `chan_` ID when the claude.ai project belongs to the new projects experience. claude.ai has two kinds of project, classic projects and projects in the new projects experience, and this rule about the `chan_` ID is for the second kind.